**Attaching the same Claude Tag Bundle twice**

Suppose a script attaches a Claude Tag Bundle to a Slack channel and later sends the same request again. The second call gets back the existing Bundle Target, meaning the entry for the attachment that is already in place. The same holds when the destination is a Slack workspace. This is the documented behavior of `POST /v1/organizations/claude_tag/bundles/{bundle_id}/targets`, the Attach Bundle endpoint in the Claude platform's beta organization API.